A user who asks for a company snapshot, fact sheet, one-pager, profile, overview document or tear sheet, particularly one naming a company or ticker, is making the kind of request meant to activate the S&P Global tear-sheet skill. So is someone wanting an equity research summary, an M&A company profile, a corporate development target profile, a sales/BD meeting prep document, or any other concise financial summary of one company. The skill ships in the partner-built S&P Global plugin within the anthropics/financial-services GitHub repository.